**Does every client pick up tracing settings from the environment?**

*We're refactoring how we construct Anthropic Java SDK clients, and a teammate wants to drop the `fromEnv()` step from the builder chain. Our OpenTelemetry settings come from environment variables. Is that safe?*

No, that change would disconnect those settings. A client in the Anthropic Java SDK reads the OpenTelemetry environment variables only when it is built with `fromEnv()`. Leave the call out and the variables go unread, even though they are set in the process. Either of these forms includes it:

```java
var client = AnthropicOkHttpClient.fromEnv();

var builtClient = AnthropicOkHttpClient.builder()
    .fromEnv()
    .build();
```

If the refactor is meant to add more configuration, use the builder form and keep `.fromEnv()` in the chain.